A QA engineer testing a hotel group's Android app is writing cases for what happens when a guest finishes talking to support over Zoom. She wants to know whether ending the conversation and letting go of the service are the same call.

The Zoom plugin's Android reference map, in the GitHub repository anthropics/knowledge-work-plugins, lists them under separate headings for the Zoom Contact Center Android SDK. Engagement control has two methods, one named for chat and one for video:

```
endChat()
endVideo()
```

Release has a single method, which takes a key:

```
releaseZoomCCService(key)
```

The map places `logoff()` in a third group, the service lifecycle methods. The engineer can therefore write separate cases for ending a chat, ending a video and releasing the service. The map doesn't describe the `key` argument, so she checks the primary reference at https://marketplacefront.zoom.us/sdk/contact/android/index.html.